An engineering manager has three new hires starting and a backlog of bugs. She would like her team to ask an AI assistant about their actual code without copying files over one at a time.

Alongside the Claude Enterprise plan on September 10, 2024, Anthropic introduced a native GitHub integration for engineering teams. It syncs GitHub repositories with Claude, so engineers can work alongside their codebase to iterate on new features, debug issues or onboard new engineers. Availability was limited at launch. On the day of the announcement, the integration was in beta for early Enterprise plan users, and Anthropic said it planned to make it more broadly available later that year.